Fatima has rewritten her weather tool to return tidy JSON data and plans to leave the unstructured part of the reply empty. A colleague asks whether dropping the text version could cause trouble for existing integrations.

The Model Context Protocol (MCP) specification 2026-07-28 addresses this directly. For backwards compatibility, a tool that returns structured content in `structuredContent` SHOULD also return the same JSON, serialized as a string, in a TextContent block (an item with `"type": "text"`) inside the `content` field. Fatima's result then carries both:

```json
{
  "resultType": "complete",
  "content": [
    { "type": "text", "text": "{\"temperature\": 22.5, \"conditions\": \"Partly cloudy\", \"humidity\": 65}" }
  ],
  "structuredContent": { "temperature": 22.5, "conditions": "Partly cloudy", "humidity": 65 }
}
```

The quotes inside the text value are escaped because the JSON travels there as an ordinary string.